# Before and After Claude Code at Delight.ai

Delight.ai builds customer support agents on Sendbird's infrastructure. Clara Park, a software engineer on Sendbird's AI/ML team, compared the team's work before and after it adopted Claude Code in November. The figures below are her account, and PR stands for pull request.

| Measure | Before | After |
|---|---|---|
| Time to fix, test, and deploy a production agent issue | About a week | One or two days at most |
| PRs created per week | Around 700 (early November) | Closer to 1.6K (by May) |
| PRs merged per week | Around 600 (early November) | Closer to 1.3K (by May) |
| Park's own workload | One or two tickets a day | Hands a task to Claude Code, steps away, returns when it is done |

**Fix time.** Errors such as wrong pricing or incorrect legal language demand an immediate fix. Park said the old week was mostly manual work, because every AI engineer kept a separate Python notebook for generating and labeling test conversations. The time dropped after the team integrated everything into one tool that all the engineers use.

**Pull requests.** Park described both counts as roughly doubling, and said the growth aligns with the team's rising Claude Code token usage.

**Testing.** The team built essentially its whole debugging and regression testing workflow on Claude Code. In Park's words, "It lets us test agents at scale and catch issues before they reach customers, which we couldn't really do before." The case study reports that every customer deployment is regression-tested through this tooling.

**Architecture questions.** Park used to take these straight to her manager or a senior engineer. She now works through them with Claude Code first and arrives with options.